Unchanged text earlier in a Claude API prompt does not produce a cache hit by being unchanged; some previous request must have written an entry ending at that position. When the hash at the `cache_control` breakpoint matches nothing, the system tries the preceding block's prefix hash, then the one before it, and so on, searching for such prior writes. This block-by-block backward search during prompt cache reads is known as the lookback.